**My wrapper has a per-request `fast=True` flag that adds the speed field. How should that flag behave on Microsoft Foundry?**

Make it switch deployments instead of adding a field. On Claude in Microsoft Foundry, fast mode (faster output at premium pricing) is chosen by the deployment. Fast mode models have their own IDs ending in `-fast`, such as `claude-fable-5-2-fast` for Claude Fable 5.2. Your wrapper should send the Messages API request to a deployment of that model and leave `speed` out entirely.

The rule is identical for Microsoft Foundry (hosted on Azure) and Microsoft Foundry (hosted on Anthropic), although they list different fast mode models. When the flag is off, or when you fall back after a rate limit error, route the request to a deployment of the standard model.